Stopping a running Claude Managed Agents session is a request that takes effect at the next safe boundary, after which the session becomes idle. Until then it continues working, so the client should keep reading the stream. The request uses the same path as any other client event: an entry of type `user.interrupt` passed to the TypeScript SDK's send method. A session paused at its budget accepts that event but ignores it.

```ts
await client.beta.sessions.events.send(session.id, { events: [{ type: 'user.interrupt' }] })
```